# The four kinds of Claude Tag channel work

Claude Tag lets people work with Claude in Slack channels. Work in those channels bills to the organization's usage balance, and the analytics page at `claude.ai/analytics/claude-tag` sorts that channel spend into four categories so that an admin can tell which kind of work is driving it.

**Engaged** covers threads in which a person addressed Claude. Three actions place a thread here: someone @-mentioned Claude, someone replied to Claude, or someone asked it for a reminder.

**Proactive** covers work that Claude picked up or began on its own, before anyone addressed it. A working session that Claude starts unprompted is billed, and the charge to the usage balance appears in this category.

**Scheduled** is recurring scheduled work.

**Monitoring** is Claude reading the channels it belongs to. This is the one category that isn't billed. Reading a channel draws nothing from the usage balance, whether or not anyone tags Claude there.

The line between Monitoring and Proactive matters most when reading the page. Both describe activity that can happen without a person asking for anything, but only one costs money. While Claude reads, the activity is Monitoring and free. Once Claude starts a working session on its own, that session is Proactive and billed.

For Engaged, Proactive and Scheduled, the analytics page shows each category's share of channel spend over a period that you pick. Monitoring has no such share and shows as not billed. These shares are approximate. They suit a question such as whether recurring jobs or direct requests account for more spend, while exact amounts come from the invoice.